**Support questions: "I never saw Continue with Claude"**

Your listed connector uses sign-up from your connector, part of the beta for signing in with Claude, and Anthropic has turned on its dialog box. These answers help your support staff sort reports that it didn't appear.

*A customer on Claude Enterprise saw nothing, yet our tester's Enterprise account did.* People in an Enterprise organization get no dialog box. Your connector's test page on claude.ai is the exception and can show it to Enterprise accounts.

*Someone added the connector for their whole Team organization and got no prompt.* That is expected. Members see the dialog box when they first connect, unless an admin manages how they sign in to the connector.

*A returning user wants to see it again.* Once a person has the connector and has completed sign-in, they must remove it and add it again.

*The button says **Reconnect** or **Re-authorize**.* Neither state displays the dialog box. A failed connection is one way to reach them.

*The user added our server as a custom connector.* Custom connectors don't get the dialog box.

*Would a region picker matter?* Yes. A form shown in Claude before connecting, including a server URL field or another required field, prevents it.

*How do we reproduce a clean sign-up?* Take a Free, Pro, Max, or Ultra account that has neither the connector nor an account in your product, and a browser logged out of your product. Add the connector from the listing, click **Continue with Claude**, and finish connecting. The pages should match those from the test page.